Up to 57 points of extra solved tasks appeared on one coding benchmark in Anthropic's tests after a single request setting changed, while a second benchmark gained nothing. The price of each solved task did not go up, but no money was saved either. The change was a larger output cap on the Claude API: `max_tokens` set to 64,000. It belongs with the levers that improve results rather than those that shrink a bill.